Who changes a skill in Claude Desktop for Claude for Government depends on where the skill came from. If administrators delivered it, the user asks them to make the change. If it is the user's own skill and the user is working in Chat, the user requests a new version from Claude and applies it. The extra step exists because directly editing a saved skill is something Claude can't do in Chat.